An error response in the Model Context Protocol (MCP) specification 2026-07-28 is sent when an operation fails or encounters an error. It MUST include an `error` field with a `code` and a `message`, and the code MUST be an integer. A `data` member MAY add information of any type, such as nested errors. The response MUST carry the same ID as its request, except where a malformed request made the ID unreadable.

```typescript
{
  jsonrpc: "2.0";
  id?: string | number;
  error: {
    code: number;
    message: string;
    data?: unknown;
  }
}
```